**What value `environment_id` takes on Amazon Bedrock**

`environment_id` selects the sandbox where a session's tools run in the Claude Managed Agents beta on Amazon Bedrock. Its value is an Amazon Resource Name (ARN), because Bedrock offers no environments API. Two kinds of ARN fit. The ARN of your AgentCore Runtime, or of one of its endpoints, places the tools in your AWS account. Your Amazon Bedrock project's self-hosted environment ARN places them on your own machine. You set the field at session creation. The Java SDK spells it `environmentId`, PHP uses `environmentID`, and C# and Go use `EnvironmentID`.